**Honestly, I pick Claude models on gut feeling. What's a more reliable way to choose one for my prompt?**

Measure accuracy first and look at cost second:

1. Set an accuracy floor, the share of cases a model must get right before you'd ship it. Base it on what one wrong answer would cost you: the higher that cost, the higher the floor.
2. Run every model on the same cases with the same prompt. Each case is an input plus an expected answer that a person wrote before any model ran.
3. Drop any model that doesn't clear the floor.
4. Take each call's cost from the `usage` block of its Messages API response, add the calls up, and divide by the tasks the model completed.
5. Pick the remaining candidate with the lowest cost per completed task.